**A running call doesn't block other tools**

A running async call on the Claude API leaves Claude free to keep calling tools. An async call is one your application answered with a running result, a reply saying the work is still in progress. During that time Claude, on a model that supports async tools, can call a risky tool such as a deploy or a payment before an approval or a check has passed. Any approval or check of that kind must be enforced in your application's own code.